Your machine's filesystem is the target of built-in tools as long as you use the Claude Agent SDK, because those tools run in the process you operate. Once the agent moves to Claude Managed Agents (beta), the target becomes `/workspace`, and execution happens in the sandbox that belongs to the session. The tools are the same ones as before. To make them available to a managed agent, add the entry `{"type": "agent_toolset_20260401"}` to its tools.